Ines runs a two-person startup and has three AI tools available to her. She worries that picking the wrong one means getting a different assistant, so she keeps hesitating before each task.

Anthropic's guide "The Founder's Playbook: Building an AI-Native Startup" answers this in its Idea stage chapter. Of Chat, Claude Cowork, and Claude Code, it says: "The three share the same Claude underneath; what changes is the workspace around it."

Her choice is therefore about surroundings, and the task decides it. Chat is fast and conversational with no setup, which suits a question or a rewrite. Claude Cowork adds folder access, connectors, skills, and scheduled runs for research and finished documents. Claude Code adds codebase access, diffs, git, and development environments for writing, testing, or shipping software.